CODE_OF_CONDUCT.md is the file that holds the Code of Conduct for anthropics/claude-code-action, Anthropic's GitHub repository for Claude Code Action. Its text is adapted from the Contributor Covenant, version 2.0. The Community Impact Guidelines inside it, which community leaders follow when deciding the consequences of a violation, were inspired by Mozilla's code of conduct enforcement ladder.